# Self-test: Resumable Messages with tools

Resumable Messages is a beta feature (header `resumption-2026-10-08`) that lets a paused assistant turn continue in a later request through a resumption token. Decide whether each statement is true or false, then read the answer.

**1. The token is a top-level field of the response.**
False. It sits in `stop_details.resumption`, for example `"stop_details": {"type": "max_tokens", "resumption": {"type": "available", "token": "Er0BCkYIBxgC..."}}`.

**2. A paused response's `content` can be sent back without filtering out half-finished blocks.**
True for a non-streamed response or the SDK's final message, where `content` lists complete blocks only.

**3. A complete `tool_use` block in a paused response must be paired with a `tool_result` when you resume.**
False. The resuming request returns that `tool_use` block on its own, without any `tool_result`.

**4. The token is all that you add when a response returned a `container`.**
False. In that case the container ID goes into the resuming request together with `resumption.token`.

**5. An interactive CLI sign-in can supply the access token on the Claude API.**
True. Requests can take their access token from that sign-in, and other credentials are available too.

**6. On a cloud platform, the setup is the same as on the Claude API.**
False. You use the platform's credentials and follow the rules for cloud platforms first. Some of those rules prevent a lost token or a higher cost.

**7. Retrying a failed resuming request has no side effects.**
False. The retry can run server tools a second time, and the API bills retries that it serves.